**I've always treated hitting `max_tokens` as a dead end for a streamed Claude reply. Still the case if the request enables Resumable Messages?**

Not necessarily. Resumable Messages is a beta feature, and on a request that enables it, reaching `max_tokens` ends the stream with a stop reason. Check the `message_delta` event, which comes near the end of the stream and carries that stop reason. If the event has a resumption token, you can resume the stream. Reaching the server timeout follows the same path, with one warning: in some cases the server timeout ends in a `timeout_error` instead, so your code needs to handle that outcome as well. Resume only when the token is actually present, and don't expect this behavior from requests that haven't enabled the beta.